`download_attachment` is the tool of the Claude Code Discord plugin that retrieves files, since attachments are not auto-downloaded. The `<channel>` notification for a message lists each attachment's name, type and size, and the assistant makes the call when it wants the file:

```
download_attachment(chat_id, message_id)
```

All attachments of that message are saved to `~/.claude/channels/discord/inbox/`, and the tool returns file paths and metadata. It works the same way for historical messages found via `fetch_messages`.